Minutes after submitting a large set of survey responses to Claude for theme analysis, a market research developer spots that her prompt template points at last quarter's questions. The answers will be useless, so she wants to call the job off from her Rust admin tool.

The work was submitted through the Message Batches API, where a batch can take up to 24 hours, and the API lets her cancel it. In the Claude API Rust SDK, she passes the batch's ID to `cancel`:

```rust
let batches = client.messages().batches();
batches.cancel(&batch.id).await?;
```

The `batch.id` value is the one returned by `batches.create(requests).await?`, so a tool that stored the ID at creation has what it needs. When her code reads result lines, canceled is one of the possible `MessageBatchResult` outcomes besides `Succeeded` and `Errored`, and calling `.kind()` on the result identifies it.